A merge queue's branch contains the pull request's code, so your GitHub App's key should never reach it. In the `pr-review-crew` quickstart from anthropics/claude-quickstarts, the hard gate, which hands the `review-crew / people` check to your own App, handles this by answering the queue's check from the default branch, after the ordinary queue job has run. The ordinary job is also kept apart from that code: it checks out only the default branch, carries no model key and runs nothing from the pull request. The App-backed version is the queue job in `gate.yml`.